"If the model isn't reasoning first, does the token dial do anything?" asks a developer whose karaoke app uses Claude Sonnet 5.5 to suggest songs and call a queue tool.

It does, because two separate Messages API controls are involved. The `thinking` parameter decides whether Claude reasons in thinking blocks ahead of its answer. The `effort` parameter decides how much work goes into the full response. Effort reaches every output token, including text and tool calls, so it operates with thinking on or off.

On Claude Sonnet 5.5, responding without up-front thinking uses `between_tools`, not `"disabled"`. With the Python SDK, these arguments combine both controls:

```python
thinking={"type": "between_tools"},
output_config={"effort": "low"},
```

`between_tools` works at `low`, `medium` and `high`. It returns a 400 error at `xhigh` or `max`, where adaptive thinking, the model's default, should be used.